# Questions and Answers: What Did the Lost Reasoning Cost?

These answers cover Claude API integrations on models with preserved thinking, such as Claude Opus 5.5, Claude Sonnet 5.5 and Claude Haiku 5.5. On those models, editing an earlier turn invalidates the `thinking` blocks after it, and the `drop_block` setting discards that reasoning where `error` would fail the request.

**We know our harness drops reasoning. How do we learn whether it matters?**
If the project has an eval, use the three-arm protocol: the current harness's existing score (Arm 1), a measurement run (Arm 2) and the fixed harness (Arm 3), compared as an A/B/C experiment over a single frozen input set. Arm 2 answers this question.

**What changes in Arm 2?**
The harness keeps all of its history edits. The eval runner's configuration sets `drop_block`; that change is never made in production code.

**What gets recorded?**
Save `input_transformations`, whose entries point to the dropped blocks, from every response. Then attach those records to the score and token usage of the conversation that they came from.

**Why join them instead of reading the overall score?**
The join separates conversations that lost reasoning from those that kept it. You can then see whether the affected group scored lower or consumed more tokens, and how large the gap is.

**What does the final comparison contain?**
For each traffic class, place these next to each other: the scores of all three arms, the token usage, and two drop counts. There are two because only Arm 2 and Arm 3 run with `drop_block`. Count new dropped blocks per conversation, since one stale block reappears on every later request that replays it.